**Tool results and BashTool in Claude Code 2.1.51**

Claude Code 2.1.51 began persisting tool results larger than 50K characters to disk, where the previous threshold was 100K. The changelog says this reduces context window usage and improves conversation longevity. In the same release, BashTool started skipping the login shell (the `-l` flag) by default when a shell snapshot is available, improving command execution performance. That behavior previously required this setting:

```bash
CLAUDE_BASH_NO_LOGIN=true
```